Whether a project is the right use of one's finite time is a question for Career Altitude, or Level 4. One step down, Field Altitude (Level 3) considers how the work sits in the broader landscape. Strategic Altitude (Level 2) covers what was learned and what to do next, and Ground Level (Level 1) is the hands-on work, troubleshooting and optimizing. These four altitude levels are the scheme set out by the Decision Tree Navigation skill in Anthropic's bio-research plugin.